**Browser use and zero data retention**

*Is Claude's browser use tool ZDR eligible? And which retention rules apply to the screenshots?*

Yes, the browser use tool (`browser_toolset_20260801`) is eligible for zero data retention (ZDR), with restrictions that apply to Covered Models.

It is a client-side tool: your application runs the browser, and Anthropic does not run browser actions or retain page content beyond standard API handling. Once your application returns screenshots, page text, or tab state to Claude, that material is API request content. It follows the standard retention policy, or your ZDR arrangement if you have one. Eligibility alone doesn't change the terms, so without a ZDR arrangement the standard policy is the one that governs those results.